**Do I have to leave a 4-series model to use my own tools?**

Not if the application runs on one of the supported IDs. For Haiku that is `claude-haiku-4-5-20251001`, and for Sonnet it is `claude-sonnet-4-6`. On the Opus side, `claude-opus-4-5-20251101`, `claude-opus-4-6`, `claude-opus-4-7` and `claude-opus-4-8` all qualify. Outside the 4 series, `claude-mythos-preview` and a range of 5-series models are covered as well. Each of them works with the Claude Platform feature for defining tools.